Rafael oversees AI agents that run in SaaS tools, cloud accounts, laptops, and code at an energy company. He wants the same guardrails and the same audit trail to apply to Claude, without telling teams to pause their rollout.

Onyx Security is an AI control plane that provides observability, security, and governance over AI agents across SaaS, cloud, endpoint, and code. Its Claude Compliance API integration extends Onyx's guardrails and audit trail to Claude deployments. Security teams can monitor usage, enforce policies, prevent data exfiltration, and meet compliance requirements without slowing Claude adoption.

The Compliance API is available to Claude Enterprise plans and Claude Platform customers, though Claude Platform data excludes prompts and model responses. In Rafael's Claude Enterprise organization, the Primary Owner enables it from Organization settings > API and an access key is created. He then follows the Onyx Security setup guide.